**Glossary: preservation terms in Access Transparency**

Access Transparency reports Anthropic personnel's access to covered Claude content through the Compliance API Activity Feed. The terms below concern the cases where content is kept as well as viewed.

**Preservation.** Anthropic's retention of specific content past the standard retention window. It is rare. One example is severely harmful content that a safety review has confirmed and that an ongoing investigation needs. The action is logged and visible to the customer.

**`cmek_preserve`.** The activity type written when content is preserved. Human review ordinarily comes first, but the event appears whether a reviewer or an automated safety pipeline started the preservation.

**CMEK.** A customer-managed encryption key. In a CMEK organization, preserved content is re-encrypted outside that key so that the investigation can proceed independently of it. All other retained content stays under the customer's key, and the `cmek_preserve` event documents the move.

**`accessed_at`.** On an `anthropic_access` event, the time a person viewed the content. On a `cmek_preserve` event, the time the content was preserved.

**`created_at`.** The time Anthropic recorded the event, which usually shows up in the feed shortly afterward.

**`reason_code`.** An enum with a closed set of four values. Anthropic will update its Access Transparency page if it introduces another.

- `safety_review`: the content was viewed in a usage-policy or safety investigation.
- `incident_response`: the content was viewed while Anthropic investigated an incident affecting the organization.
- `policy_violation_investigation`: the content was preserved during a Trust and Safety policy-violation investigation.
- `csae_report`: the content was preserved as evidence for a child safety (CSAE) report.